**Message order when mixing a summary with exact recent turns in a new thread**

*Q: Summary plus my last exchange unedited: which goes first in the create request for a Claude message thread? Can I copy the turns as is?*

A: The `assistant` message with the `compaction` block leads, the recent turns follow, and a `user` message comes last:

```json
{
  "messages": [
    { "role": "assistant", "content": [{ "type": "compaction", "content": "[summary text]" }] },
    { "role": "user", "content": "How long does standard shipping usually take?" }
  ]
}
```

Edit the copies in one case: on models with preserved thinking, strip `thinking` and `redacted_thinking` blocks from the turns you add. Include the `compact_20260112` edit with `pause_after_compaction` set to `true` and the beta headers `message-threads-2026-08-12` and `compact-2026-01-12`. Threshold compaction on threads is available on the Claude API, Claude Platform on AWS, and Claude in Microsoft Foundry.